**SearchFit SEO plugin**

SearchFit SEO is a plugin listed in the Claude plugin marketplace on claude.com. It is a free, AI-powered toolkit for SEO (search engine optimization), and its listing describes it as bringing "professional-grade search optimization directly into Claude Code." The listing's short summary names six areas of work: audit, strategy, optimize, markup, keywords and visibility. It also calls the toolkit comprehensive.